**Q: Is there a per-user cost report in the Go SDK? I found the usage reports but I want the cost one for users.**

Yes. The Anthropic Go SDK (anthropic-sdk-go) exposes it as a beta method under organization analytics: `client.Beta.Organization.Analytics.UserCostReport.List`. It takes a `context.Context` and a query of type `anthropic.BetaOrganizationAnalyticsUserCostReportListParams`, and it sends GET /v1/organizations/analytics/user_cost_report.

```go
var query anthropic.BetaOrganizationAnalyticsUserCostReportListParams
page, err := client.Beta.Organization.Analytics.UserCostReport.List(ctx, query)
```

Here `page` has the type `*pagination.ReportPageCursor[anthropic.BetaAnalyticsCostUsersItem]`. Note that the pagination wrapper is `ReportPageCursor`, not the `PageCursor` type that many other organization list methods return, so declare any variables or helper signatures accordingly. Each item in the page is an `anthropic.BetaAnalyticsCostUsersItem`.